What did Black Friday weekend reveal about Shopify's systems, its people and its agents? Farhan Thawar, who leads the company's engineering as VP and Head of Engineering, takes up that question in a thirty-minute talk scheduled for 11:20 to 11:50 AM PT on December 3, 2026. The claude.com webinar page gives the talk the title "Engineers, agents, and Black Friday: what Shopify learned at peak."